Token counts can be higher on Claude Opus 5.6 than on Claude Opus 4.6, Claude Opus 4.5 or Claude Opus 4.1, because the same text can take more tokens. When you migrate Messages API code from one of those three models, allow for the increase in your limits and in your estimates. Claude Opus 5.6 costs less per token than each of the three, so price per token and token count are separate things to consider.